A town's recycling hotline bot has run on `claude-sonnet-4-6` for a while. Residents now ask two things at once, such as their pickup day and whether pizza boxes are accepted, and the contractor suspects that combined lookups demand a version 5 model.

They do not. Parallel tool use, in which one Claude API response may hold several `tool_use` blocks, is supported on these version 4.x models:

- Opus: `claude-opus-4-8`, `claude-opus-4-7`, `claude-opus-4-6`, `claude-opus-4-5-20251101`
- Sonnet: `claude-sonnet-4-6`
- Haiku: `claude-haiku-4-5-20251001`

The bot's current model is on that list, and multiple tool calls in one response are possible by default. The contractor's work lies in the handler: run each requested call, then send one `tool_result` per call in the next user message, matched by `tool_use_id` and placed before any text content.